**Code review: streaming loop on a message thread**

The change under review streams responses on a message thread, the beta Claude Messages API feature (header `message-threads-2026-08-12`) in which each continue request names the previous response `id` and sends only new messages. The submitted logic, in pseudocode:

```text
on message_start:   take the response id, send the next continue request
on stream dropped:  retry the same continue request until it succeeds
on thread_not_found: log "thread expired"
```

**Line 1: too early.** Streaming is supported on threads, and the `id` does arrive in `message_start`. Save it there, but continue from it only once `message_stop` has been received. A continue request sent sooner can return a 404, since a previous response that is still generating is one cause of `thread_not_found`.

**Line 2: the loop needs an exit.** Resending the same continue request after a drop before `message_stop` is correct. The connection may have failed while the server was still generating, though, or after it saved the response, so the retry can be rejected with `thread_continue_in_flight` or `thread_already_continued`. On either error, replay the full conversation in a new create request. Replaying your exact copy is safe. Switching to the SDK thread helper would not supply this retry, because the helper doesn't resend the continue request after a dropped stream.

**Line 3: the log message guesses.** Expiry is only one cause. The API may have served the turn without storing it, as with a tool call truncated by `max_tokens`. A fallback model may have written the previous response, that response may hold a `compaction` block, or the new messages may hold one with a summary.

Suggested version:

```text
on message_start:   save the response id
on message_stop:    allow the next continue request
on stream dropped:  resend the same continue request
  on thread_already_continued or thread_continue_in_flight: replay
on thread_not_found: log the code, then recover
```